Before a site relaunch, a content coordinator at a travel agency has to rewrite page titles and descriptions and wants to know how long they should be. The on-page SEO audit in the `/seo-audit` skill, part of Anthropic's Marketing plugin in anthropics/knowledge-work-plugins, gives concrete checks. It evaluates each key page, meaning the homepage, top landing pages and recent blog posts. Title tags should be present, unique, within 50-60 characters, and include the target keyword. Meta descriptions should be present, compelling, within 150-160 characters, and include a call to action. Under these checks, two destination pages sharing one title would fail the uniqueness test, and a description that runs well past 160 characters or never invites the reader to act would also fall short.